A new hire starts next week, and Priya, an HR coordinator, has several chores ahead: review the onboarding steps, see how earlier onboardings went, fill in the start date, begin a fresh checklist and tick off finished items. Her team uses Process Street, and she wonders how much of this can be handled through Claude.

The Process Street integration for Claude names six capabilities in its marketplace listing. It can retrieve workflow details, inspect run history, check task status, update form fields, trigger new runs and complete tasks. The first three read information and the last three change it. Priya's chores line up with them: workflow details for the steps, run history for past onboardings, a form field update for the date, a new run for the checklist and task completion for finished items.